Omar maintains internal tooling for a furniture maker. He is writing a JavaScript program that will offer tools to Claude, and he wants to know where to set the label that Claude gets when it connects. His first guess was the folder name.

In the MCP TypeScript SDK, usable from plain JavaScript, that identity belongs to `McpServer`, the object that speaks MCP. Its `name` and `version` are what a client such as Claude sees on connecting. Anthropic's quickstart "Build your first MCP server for Claude" creates it like this:

```js
import { McpServer } from '@modelcontextprotocol/sdk/server/mcp.js';

const server = new McpServer({ name: 'quickstart-server', version: '1.0.0' });
```

In that project the folder is called `mcp-quickstart`, while the client sees `quickstart-server` at version `1.0.0`. Omar puts his own values in those two fields and then adds tools to the same `server` object.